**Q: The little helper pod for my Binder Gauntlet run is stuck `Pending` with a volume event. I suspect storage rather than GPUs. Am I on the right track?**

You are. That helper is the utility pod, which mounts the work volume and sleeps so that `kubectl cp` and `kubectl exec` have somewhere to land. The Binder Gauntlet cluster troubleshooting table (anthropics/life-sciences) gives two likely causes: the storage class does not support the access mode you asked for, or a ReadWriteOnce volume is attached to another node. Running `describe pvc` and `describe pod` tells you which.

The guide's volume advice is to use a ReadWriteMany storage class if your cluster offers one, and otherwise ReadWriteOnce with every pod pinned to one GPU node by a `kubernetes.io/hostname` selector.